**Questions and answers: moving from GitLab Feature Flags to Unleash with Claude Code**

*Which tool handles the move?*
The `migrate-gitlab-flags` skill does. It is part of Unleash Feature Flags, a plugin listed in the Claude marketplace that supplies Unleash feature management for Claude Code. Feature flags are switches that code is wrapped behind.

*What does the skill migrate from?*
It starts from a codebase that uses GitLab Feature Flags. According to the skill's own description, GitLab Feature Flags is a legacy API that is compatible with Unleash and is authenticated with `UNLEASH-INSTANCEID`.

*What does it migrate to?*
The destination is a modern Unleash v8 server.

*What work does the migration involve?*
Among its tasks, `migrate-gitlab-flags` inventories the flags and the strategies.

*What supports the plugin's skills, and where does it run?*
An Unleash MCP (Model Context Protocol) server comes bundled with the plugin and backs it. That MCP server runs on the user's own computer.

*Is migration all the plugin does?*
No. Migrating flags from GitLab is one part of a wider scope, which the plugin's marketplace listing calls "the full flag lifecycle". The skills in Unleash Feature Flags also evaluate risk, create and wrap flags, plan rollouts, and clean up stale flags, so the plugin that moves a codebase away from GitLab Feature Flags also covers flag management in Unleash.